The `container` field matters when you answer a `tool_use` response under programmatic tool calling, the Claude API feature in which code running in the `code_execution` tool calls your client tools. Pass its `id` back in the follow-up request. The user message itself is built as it is for a waiting server tool: only `tool_result` blocks, one for each client `tool_use` block. The result block for the `code_execution` call arrives once the code completes, and completion can take more than one round of tool results.